**One check says yes, another says no**

Omar leads a two-person team building an internal support agent with the Claude Agent SDK. His teammate added a function that waves through file reads to cut down on approval prompts. Omar already has one that refuses anything under a certain folder. He wonders which wins when the agent reads a file in that folder.

Both functions are hooks, callbacks that the SDK calls on an agent event, and both match `PreToolUse`, which fires before a tool call. When several hooks match the same event and return permission decisions, the SDK applies the most restrictive result. So if the teammate's hook returns `permissionDecision: 'allow'` and Omar's returns `permissionDecision: 'deny'`, the denial stands and the tool call is stopped.

Finishing order does not settle it. Matching hooks run in parallel and can complete in any order, so each should be written to decide on its own.